**Q: I keep seeing double tildes, like `~~chat`, in Anthropic's example plugin from the create-cowork-plugin skill. What's the deal with those?**

Those are connector placeholders. The example `CONNECTORS.md` file in the create-cowork-plugin skill, part of Anthropic's knowledge-work-plugins repository, explains that plugin files use `~~category` as a placeholder for whatever tool the user connects in that category. It adds: "Plugins are tool-agnostic." So `~~chat` stands for the user's chat tool without naming a product. The same file documents the plugin's connectors in a table with four columns, Category, Placeholder, Included servers and Other options. Here is the header with one of its rows:

```markdown
| Category | Placeholder | Included servers | Other options |
| --- | --- | --- | --- |
| Chat | `~~chat` | Slack | Microsoft Teams |
```